Farid, who writes a Model Context Protocol (MCP) client for researchers, has an idea for changing how servers describe themselves and get discovered, and he drafts a proposal addressed to the team behind the official catalog. If the idea concerns Server Card, he has the wrong recipient. The Server Card format and its discovery mechanism are owned by the MCP Server Card Working Group. The Registry Working Group's part is limited to coordinating on alignment with `server.json`, its standardized server description format, so that the two schemas do not diverge. The link matters to Farid as a consumer too: according to the Registry Working Group's charter, the MCP Registry will expose Server Cards plus local package-related metadata for published entries. His format proposal belongs with the Server Card group.